# Annotated terminal log: a refused classic project delete

An administrator of a Claude Enterprise organization is retiring a finished project through the Compliance API, using cURL and a Compliance Access Key with both `read:compliance_user_data` and `delete:compliance_user_data`. The first Delete project call returns HTTP 409:

```json
{
  "error": {
    "type": "invalid_request_error",
    "message": "The \"claude_proj_01KGp4eZNug9ri4kE35RSppq\" project cannot be deleted as it has chats attached to it. Delete or detach all chats, and try deleting the project again."
  }
}
```

*Note 1.* This is a classic project, the kind that bundles chats, and it cannot be deleted until no chats are attached. A project in the new projects experience behaves differently: one delete takes its remote sessions, attachments, and Claude's memory for it, though some content can remain.

The administrator takes user IDs from List organization users and lists each user's chats in the project:

```bash
curl --fail-with-body -sS -G \
  "https://api.anthropic.com/v1/compliance/apps/chats" \
  --data-urlencode "user_ids[]=$USER_ID" \
  --data-urlencode "project_ids[]=claude_proj_01KGp4eZNug9ri4kE35RSppq" \
  -H "x-api-key: $ANTHROPIC_COMPLIANCE_ACCESS_KEY" \
  -H "anthropic-version: 2026-10-21"
```

*Note 2.* `project_ids[]` is not accepted alone. It requires at least one `user_ids[]` value.

Each unwanted chat is then deleted, permanently:

```bash
curl --fail-with-body -sS -X DELETE \
  "https://api.anthropic.com/v1/compliance/apps/chats/$CHAT_ID" \
  -H "x-api-key: $ANTHROPIC_COMPLIANCE_ACCESS_KEY" \
  -H "anthropic-version: 2026-10-21"
```

*Note 3.* A chat worth keeping can be moved out of the project in claude.ai instead. With the project emptied, the administrator retries Delete project.

*Note 4.* Two things are still in place afterward. Code artifacts that Claude created in the deleted chats, or that users created by sharing chat content, need Delete code artifact. The project's Cowork scheduled tasks have no delete endpoint in the Compliance API, so the administrator asks each task's owner to delete it in claude.ai.